"How do I compare these software vendors without a table of forty features?" asks a product marketing manager who needs one slide for a planning meeting. A 2x2 matrix, a chart with two axes that sorts companies into four quadrants, would fit on the slide, provided he chooses the axes well.

The Market Researcher plugin in Anthropic's anthropics/financial-services repository addresses this in the Frameworks Reference file of its competitive-analysis skill. Under Technology/SaaS, the file names two common axis pairs. The first sets product breadth against customer segment. The second sets integration depth against geographic reach.

With the first pair, he places each vendor by how wide its product line is and by which customers it serves. With the second, he places them by how deeply their products integrate and how far their geographic coverage extends. The file presents these as common choices for the industry.